**Security review question: which of our existing keys can now edit a Claude Tag Bundle's allowed domains or credentials?**

Any Enterprise Admin API key that already has the `write:claude_tag` scope. On December 22, 2026, the Claude Tag API gained endpoints that manage a Claude Tag Bundle's service credentials and its allowed or blocked domains, and existing keys with that scope can make those changes.

The endpoints launched in beta for Claude Enterprise organizations, and requests to them must include this beta header:

```
experimental-claude-tag-2026-10-21
```

For your review, list the keys that carry `write:claude_tag`, since each of them can change both the credentials and the domain lists of a Claude Tag Bundle.